Time spent with Claude open is still recorded while a user is in an incognito chat, provided that user has the monthly recap. An incognito chat is a temporary conversation kept out of chat history and Claude's memory. The chats themselves are treated differently from the time measurement: by design, Claude's monthly recap leaves incognito chats out.